**Question:** I'm looking for `ProjectTagKeys.New` in the Anthropic Go SDK and can't find it. What can I actually do with my organization's project tag keys?

**Answer:** The beta service `client.Beta.Organization.Apps.ProjectTagKeys` has only two methods of its own, and both are reads. It has no `New`, `Update` or `Delete`.

```go
client.Beta.Organization.Apps.ProjectTagKeys.Get(ctx context.Context, projectTagKeyID string, query anthropic.BetaOrganizationAppProjectTagKeyGetParams) (*anthropic.BetaProjectTagKey, error)

client.Beta.Organization.Apps.ProjectTagKeys.List(ctx context.Context, params anthropic.BetaOrganizationAppProjectTagKeyListParams) (*pagination.PageCursor[anthropic.BetaProjectTagKey], error)
```

`Get` fetches one key with GET /v1/organizations/apps/project_tag_keys/{project_tag_key_id}. `List` sends GET /v1/organizations/apps/project_tag_keys and returns a `pagination.PageCursor` of keys. The `New` method nearby belongs to the nested `ProjectTagKeys.Values` service and creates a value for a key.